Two Claude offerings on Google Cloud have names that differ only in the parenthetical that says who manages them. One is "Claude Models on Google Cloud (Anthropic managed)", whose feature support is documented on its own and shouldn't be read from Vertex AI's. A developer searching Anthropic's docs for Claude on Vertex AI wants the other one, which appears as "Claude Models on Google Cloud (Google managed)".